**Q: Beyond account scoring, what else does Travis Bryant think suits an overnight Claude Cowork run?**

Bryant, who runs US mid-market go-to-market at Anthropic, gives sales teams two recommendations, and the second is to run big strategic projects as overnight Claude Cowork routines. His 4,000-account scoring run is the showcase example. He says the same shape works for TAM (total addressable market) sizing, account research, comp benchmarking and "anything historically deferred because no team had the hours for it." If needed, he notes, you can refine the prompt the next morning.